Wei is building a chat interface that shows Claude's reply as it is generated. Her code appends every incoming piece of text to one long string. That worked in early tests, but she now needs to keep the separate parts of a reply apart and cannot tell where each piece belongs.

Claude API streaming supplies this information in the `index` field. A response is made of content blocks, and streamed text arrives as text deltas, which are incremental pieces of text. As described in the Claude documentation used by the July 2, 2024 Claude Cookbook guide on retrieval augmented generation, `index` identifies which content block a text delta applies to. Wei should keep one buffer per block, read `index` on each delta, and append the text to the matching buffer. That lets her track and update the content of each specific block in the response.